Hierarchical classification is an alternative to a single prompt for Claude ticket routing with 20 or more intent categories, where an intent is what the customer wants from the ticket. It uses a mixture of classifiers instead of one. The reason to consider it is scale: the number of examples required expands as the number of classes grows, and that can make one prompt unwieldy. Using multiple classifiers can increase latency.